**I counted to message 2 like the error said, and that message looks fine. Am I reading it wrong?**

You are likely off by one. Most async tool errors from the Claude Messages API open with the path of the offending block or field, and the numbers count from zero. Take this one:

```text
messages.2.content.0: a `tool_result` can set `status: "running"`, or follow an earlier result of the same call, only when the call's tool is a custom tool that the request defines.
```

Here `messages.2` is the third message and `content.0` is its first block. Look one message further than you did. Not every error message begins with a path, so a parser should allow for its absence.